**Q: My search tool for a Claude API agent returns dozens of fields per hit. I suspect that's hurting, but how do I decide what to cut?**

Your suspicion is sound: bloated tool responses waste context and make it harder for Claude to extract what matters. Apply one test to every field: does Claude need it to reason about its next step? Keep the fields that pass and drop the rest.

Look at identifiers as well. Return semantic, stable ones such as slugs or UUIDs in place of opaque internal references. For an article search, that could mean each hit carries a slug and a title when the next step is choosing which article to open.